Binding an access token to its intended resource keeps it from being misused at a different service. The 2026-07-28 Model Context Protocol (MCP) authorization specification pursues this by making every MCP client state explicitly which target resource it wants a token for, a MUST-level rule that matches what RFC 9728 Section 7.4 recommends. Clients state the target with the mechanism from RFC 8707, Resource Indicators for OAuth 2.0: the `resource` parameter.